Skipping every stream event whose thinking text is blank would make a client miss token estimates from the Claude API. The following event has nothing in `thinking`, yet it carries an approximate count of reasoning tokens produced since the previous estimate:

```sse
event: content_block_delta
data: {"type":"content_block_delta","index":0,"delta":{"type":"thinking_delta","thinking":"","estimated_tokens":150}}
```

The value to read is `estimated_tokens`, inside the `delta` object of a `thinking_delta`. It is a beta field, added when the request sends the `thinking-token-count-2026-05-13` beta header.